**Code review: the `view` path of a Claude memory tool handler**

The memory tool, available on all Claude 4 and later models, lets Claude create, read, update and delete files that survive between sessions, so that knowledge builds up without filling the context window. The application runs those operations. This plain Python draft handles `view`:

```python
def handle_view(tool_input):
    with open(tool_input["path"]) as f:
        return f.read()
```

**Comment 1: no path restriction.** The draft opens whatever path arrives. For security, limit all memory operations to the `/memories` directory and reject anything outside it. This is path traversal protection.

**Comment 2: directories are not handled.** Claude's call is a `tool_use` block with `"name": "memory"`, and its `input` may name a directory or a file. `{"command": "view", "path": "/memories"}` asks for a listing, while `{"command": "view", "path": "/memories/customer_service_guidelines.xml"}` asks for a file. A typical interaction starts with the first kind: after the user's request, Claude views `/memories`, receives the listing, views the relevant files, receives their contents and then answers. The draft fails at the opening step. Anthropic's example listing has a header and then a size, tab and path per entry:

```text
Here're the files and directories up to 2 levels deep in /memories, excluding hidden items and node_modules:
4.0K\t/memories
1.5K\t/memories/customer_service_guidelines.xml
```

**Comment 3: file output is raw.** In Anthropic's example, file content follows a header, and every line carries a padded number and a tab (written `\t` in both samples):

```text
Here's the content of /memories/customer_service_guidelines.xml with line numbers:
     1\t<guidelines>
     2\t<addressing_customers>
```